**Q: Does the Compliance API cover Claude's incognito chats, or do they bypass it?**

They don't bypass it. Incognito chats are included in the Compliance API, which is available for Claude Enterprise plans. An incognito chat is a temporary conversation, started with the ghost icon outside of a project, that isn't saved to the user's chat history or to Claude's memory. Those exclusions concern the user's history and the memory feature, and they don't keep the conversation out of the Compliance API. Separately, on Team and Enterprise plans, incognito chats also appear in the organizational data exports available to account Owners.